Wei inherits a backend job at a logistics firm that talks to Zoom through an old Marketplace app of the JWT (JSON Web Token) type. A colleague says "JWT is deprecated," and Wei wonders whether everything involving signed tokens has to go.

The Zoom plugin's `build-zoom-rest-api-app` skill, published in anthropics/knowledge-work-plugins, draws the line precisely. What is deprecated is the JWT *app type* on the Zoom Marketplace. JWT token signatures are not what the deprecation covers.

The skill's instruction is to use Server-to-Server OAuth instead, the flow it associates with backend automation. Wei's task is to move the job from the JWT app type to Server-to-Server OAuth, and the deprecation gives no reason to remove code merely because it uses JWT signatures. The skill covers the OAuth methods in `concepts/authentication-flows.md`.